"We tried it on one-line fixes and it looked only a little better," reports an engineer at a hotel booking startup, who compared Claude Opus 5 with the team's previous Claude model. The team's real backlog is different: a new cancellation flow touching a dozen files, and a restructuring of the pricing module.

The trial measured the wrong kind of work. Claude Opus 5 performs well on easier tasks such as single-turn edits, but there its difference from prior models is smaller. It is strongest on difficult coding tasks: multifile features, larger refactors, and end-to-end feature work. To see what Claude Opus 5 offers this team, the engineer should give it the cancellation flow or the pricing refactor and compare results on those jobs.